An individual user who wants Claude to validate, look up and search US healthcare providers by National Provider Identifier (NPI) makes the connection from Claude's settings. The user goes to Settings > Connectors, locates the entry named "NPI Registry", and clicks "Connect". That sequence links the NPI Registry connector, which depends on Claude's ability to use remote connectors.